The campaign-plan skill in Anthropic's Marketing plugin says that every campaign should be built on a five-part framework: Objective, Audience, Message, Channel, Measure. For the first part it instructs, "Define what success looks like before planning anything else." According to the skill, good objectives are SMART, meaning Specific, Measurable, Achievable, Relevant, and Time-bound. Its example is "Generate 200 marketing qualified leads from mid-market SaaS companies in North America within 6 weeks of campaign launch."